After adding a per-chat label to some Claude calls, the developer of a gardening advice app found that her client's other monitoring settings no longer applied to those calls. She had passed a dict holding only the new label and assumed it would be combined with the settings given at construction.

That assumption doesn't match how the Anthropic Python SDK handles its OpenTelemetry option. `client.with_options(open_telemetry=...)` returns a copy of the client and replaces the whole `open_telemetry` option without merging. A dict containing only `conversation_id` therefore leaves out the `tracer_provider` and `traces` values set earlier. Spreading `**client.open_telemetry` into the new dict keeps them.

```python
from anthropic import Anthropic
from opentelemetry.sdk.trace import TracerProvider

provider = TracerProvider()
client = Anthropic(
    open_telemetry={"tracer_provider": provider, "traces": {"content_mode": "content"}}
)

# Replaces everything with one key
bare = client.with_options(open_telemetry={"conversation_id": "conv_42"})

# Keeps existing settings and adds the ID
full = client.with_options(
    open_telemetry={**client.open_telemetry, "conversation_id": "conv_42"}
)
```